**How to Prepare Cross-System Data for the sysVI Workflow**

The scvi-tools skill in Anthropic's bio-research plugin lays out a basic sysVI (System Variational Inference) workflow in four steps: prepare the data, select highly variable genes (HVGs), set up and train the model, and extract representations. This how-to covers the first two, using one 10x dataset and one Smart-seq2 dataset, each of which counts as its own system.

**1. Label, combine and keep the raw counts.** Load both files and record each one's system in `obs`. Add batch labels within each system as well, such as the different samples run on each technology. Then concatenate and copy the raw counts into a layer.

```python
import scanpy as sc

adata1 = sc.read_h5ad("10x_data.h5ad")
adata2 = sc.read_h5ad("smartseq_data.h5ad")

adata1.obs["system"] = "10x"
adata2.obs["system"] = "Smart-seq2"

adata = sc.concat([adata1, adata2])
adata.layers["counts"] = adata.X.copy()
```

**2. Select HVGs with the system in mind.** The workflow asks for 4,000 genes, on the grounds that cross-system work calls for more of them. It uses the `seurat_v3` flavor on the counts layer and sets `batch_key="system"` so that the system is considered during selection.

```python
sc.pp.highly_variable_genes(
    adata,
    n_top_genes=4000,
    flavor="seurat_v3",
    batch_key="system",
    layer="counts"
)

adata = adata[:, adata.var["highly_variable"]].copy()
```

Before that final subsetting line, you can optionally confirm that the chosen genes are expressed in both systems. The object is then ready for the third step, model setup and training.